**Q: What's the minimum preflight check worth running before a Claude API call, so bad requests never leave my server?**

Validate the request structure on three points, which guards against common 400 `invalid_request_error` responses. The `model` must be a valid model ID, `max_tokens` must be a positive integer, and the `messages` array must be non-empty. In Python, with `known_models` as your own set of valid model IDs:

```python
def check(request, known_models):
    if request.get("model") not in known_models:
        raise ValueError("model must be a valid model ID")
    n = request.get("max_tokens")
    if type(n) is not int or n <= 0:
        raise ValueError("max_tokens must be a positive integer")
    if not request.get("messages"):
        raise ValueError("messages must be non-empty")
```

All three parameters are required, so the check should also fail when one is absent. A 400 from the Claude API is not retryable, so resending the unchanged request is not a fix.